**`custom_tool_use_id` in a custom tool result (Anthropic Ruby SDK)**

`custom_tool_use_id` ties a `user.custom_tool_result` event to the request it answers in a Claude Managed Agents (beta) session. Its value is the `id` of the `agent.custom_tool_use` event, such as `"sevt_abc123"`, and `content` carries the tool's output. Inspect that event's `evaluated_permission` before doing anything: an `ask` must be confirmed before the tool runs, and a `deny` is neither run nor answered.

```ruby
client.beta.sessions.events.send_(
  session.id,
  events: [{
    type: "user.custom_tool_result",
    custom_tool_use_id: "sevt_abc123",
    content: [{type: "text", text: "All 42 tests passed."}]
  }]
)
```